**Finding the value for `<COMPARTMENT_UUID>`**

When an AWS KMS key policy for Anthropic CMEK (customer-managed encryption key) is limited to certain workspaces, each allowed workspace supplies a value for the `<COMPARTMENT_UUID>` placeholder. A call to the Get Workspace endpoint gives it in the `compartment_id` field. For a manual lookup, the Claude Console has it at https://platform.claude.com/data-controls/retention: with the workspace chosen from the top dropdown menu, it appears under **Encryption key**, labeled **Compartment ID**.